**`user_actor` in a Security posture attestation**

`user_actor` is the fixed `type` of the `attested_by` object, which the Claude Compliance API Security posture endpoint uses to name the person behind an attestation. Its only other field is `user_id`, a string beginning with `user_`.

```json
"attested_by": {
  "type": "user_actor",
  "user_id": "user_01AbCdEfGhJkLmNpQrStUvWx"
}
```

The whole object is `null` in three cases: the key has neither the `read:compliance_user_data` nor the `read:org_audit` scope, the person's account is deleted or being deleted, or the endpoint does not return who attested for that organization.